**Review my diff: Claude Opus 4.6 budget call to Claude Opus 5.6**

*Python SDK. The old line is `thinking={"type": "enabled", "budget_tokens": 10000}`. I swapped the model ID and chose `high` because 10000 felt like a lot. What's left?*

The `thinking` argument still has to change, since Claude Opus 5.6 rejects a budget with a 400 error. The migrated call sets three things: the model, adaptive thinking and an effort level.

```python
client.messages.create(
    model="claude-opus-5-6",
    max_tokens=16000,
    thinking={"type": "adaptive"},
    output_config={"effort": "medium"},
    messages=[{"role": "user", "content": "..."}],
)
```

I'd also undo the jump to `high`. Effort controls how much the model thinks, and you shouldn't derive it from the old `budget_tokens` number. Begin at `medium`, then run your own tasks at `low`, `high`, `xhigh` and `max` and compare the results.